Some models on the Claude API always think, so an attempt to switch thinking off fails with a 400 error. To get past it, either pick a model that supports turning off thinking, or remove `thinking` from the request and reduce effort. Sending `{"type": "disabled"}` to such a model produces the text below, and sending `{"type": "between_tools"}` produces the same wording with `between_tools` as the name:

```text
"thinking.type.disabled" is not supported for this model. Use "thinking.type.adaptive" and to minimize thinking, set "output_config.effort" to "low".
```